Samir supervises a warehouse crew and had Claude build a page for reporting broken equipment. He wants the reports from the night shift to be waiting when the day shift opens the page, and he fears that a later redesign would wipe them out.

His page is a custom artifact, an interactive page that Claude builds for a request, and it can save what people enter. Samir turns this on by telling Claude what the artifact should keep, for example "Save each report's machine name, problem and date." Saved entries are still there the next time anyone opens the artifact, even after Claude changes it, so the reports survive a redesign.

Two conditions apply. Saving entries needs a paid plan, and each artifact has a storage limit, which the Help Center lists.